**The filesystem-based model behind progressive disclosure**

The filesystem-based model of Agent Skills lets Claude load exactly what each task requires, which is what makes progressive disclosure possible. Consider this Skill:

```
bigquery-skill/
  SKILL.md
  reference/
    finance.md   (revenue metrics)
    sales.md     (pipeline data)
    product.md   (usage analytics)
```

Asked about revenue, Claude reads `SKILL.md`, finds the reference to `reference/finance.md`, and calls bash to read that file alone. `sales.md` and `product.md` use zero context tokens until needed.